**Claude Mythos 5.2 is restricted by organization**

Claude Mythos 5.2 offers the same capabilities as Claude Fable 5.2, but it is open only to organizations that Anthropic has verified through one of its verification programs. The Cyber Verification Program is one example. For code running on Claude Mythos 5, confirm the organization's access to the newer model, and only then make the rename, shown here in Python:

```python
model = "claude-mythos-5"  # Before
model = "claude-mythos-5-2"  # After
```